One integration may need both the Activity Feed and the rest of the Compliance API's data: chats, files, projects, sessions, users, organization metadata, and organization settings. Full access of that kind requires a key that is made in claude.ai rather than in Claude Console, and the person who makes it is an organization owner or the primary owner. The key type is called a Compliance Access Key, and it isn't available to standalone Claude Console organizations, which have no parent organization.